**Q: Managed Agents, Python. Swap the system prompt on an existing agent. What's the call?**

Use `update` under `client.beta.agents` in the Anthropic Python SDK:

```python
from anthropic import Anthropic

client = Anthropic()

updated = client.beta.agents.update(
    agent.id,
    version=agent.version,
    system="You navigate GitHub repositories. Be terse.",
)
```

Here `agent` is the object you got from creating or retrieving the agent. The agent ID goes in positionally, as the first argument. Both `version` and `system` are keyword arguments: `system` carries the new prompt text, and `version` is the agent's current version. Supplying the version means a concurrent update from another process causes your call to be rejected instead of overwriting that change. A successful call yields a new agent version, available as `updated.version`.